**Why a finished browser login can still leave a tunnel connector offline**

Success in the browser doesn't prove that Claude can talk to your authorization server. For an MCP tunnel connector in Claude Enterprise, OAuth sign-in can complete on the member's side while the connection never comes up, and the usual reason is an unreachable token endpoint. Move the token exchange into the tunnel: add a route for the authorization server, then point the endpoints at the tunnel. Tell members to expect another connection step, since each of them must reconnect once you have finished.